A small sailing-log company is lining up testers for a new feature in which Claude summarizes a day's passage. Some volunteers have iPhones on an older system release, one has only an Apple Watch to offer, and the lead developer has not updated Xcode.

The feature uses Claude for Foundation Models, the Swift package that adds Claude to Apple's Foundation Models framework. It requires iOS 27, macOS 27, visionOS 27 or watchOS 27, since those are the releases whose framework supports server-side language models. Testers on earlier releases don't meet that requirement, while a watch on watchOS 27 does. The developer builds with Xcode 27.

All four operating systems and Xcode 27 are in beta. The package is a beta too, and its APIs might change during that period, which is worth allowing for in the test schedule.